`clear_thinking_20251015` names the context editing strategy that clears thinking blocks from a Claude API transcript. Context editing is a beta feature that prunes stale content and puts nothing in its place. To use this strategy, send the request through `client.beta.messages.*` with beta `context-management-2025-06-27` and set the type in `context_management.edits`:

```json
{"type": "clear_thinking_20251015"}
```

Old tool results have a strategy type of their own, `clear_tool_uses_20250919`.